Caterers using a quoting app want each estimate as an Excel file. Reviewing a teammate's draft, the lead developer sees that it names Anthropic's `xlsx` skill but passes no tools, and asks what a complete request needs.

Agent Skills are packaged instructions and files that Claude loads when relevant. On the Messages API, each request that uses them has three required parts, written here for the Python SDK:

1. The call is `client.messages.create(...)`, with no beta header.
2. `container={"skills": [{"type": "anthropic", "skill_id": "xlsx", "version": "latest"}]}` selects which skills are available inside the execution container.
3. `tools=[{"type": "code_execution_20260521", "name": "code_execution"}]` supplies the code execution tool, because skills execute through code execution in that container.

The teammate's draft is missing the third part. All three belong on every request that relies on the skill.